**How do I look up a single org-level webhook in the Claude API if I already have its ID?**

Call the Get Organization Webhook Endpoint operation, which retrieves one organization webhook endpoint by its ID. The route is `GET /v1/organizations/webhooks/{webhook_endpoint_id}`, where the last segment is the ID you already hold. This operation is in beta, so each request has to carry the header `anthropic-beta: webhooks-2026-10-07`, or it returns `404`. Two other conditions apply: Anthropic has to have turned organization webhook endpoints on for your organization, and organizations with HIPAA readiness enabled can't use them.